# A conversation about who can read what under Enterprise Frontier Safeguards

A new engineer and her team lead work at a platform that offers Enterprise Frontier Safeguards (EFS) to its customers on Claude Platform.

**Engineer:** I tried to respond to a Safety Case and got a 403. Should I look for another credential?

**Lead:** Find out who reviews it. When the customer reviews that Safety Case from their own bucket, the response is theirs to make, and we leave it.

**Engineer:** Reading a message gave me a 404 as well.

**Lead:** That depends on who holds the bucket. If we do, look there for the message's Transcript. If the customer does, the review is theirs.

**Engineer:** I could put the read in a retry loop.

**Lead:** A loop won't help in two cases. With an access token, you can't read a message in the organization that carries our customers' traffic. And if the message came from a workspace linked to a user profile, no key and no access token can read it.

**Engineer:** Suppose the workspace isn't linked any more?

**Lead:** The result is the same. A past link counts as much as a current one.

**Engineer:** One more. A customer's user profile isn't approved, yet some of their requests weren't refused with `storage_not_approved`. Did those fall outside EFS?

**Lead:** No. EFS applies to them, and the workspace's bucket holds their safety data. Because some requests from unapproved profiles might not be refused, we never use that 400 error to work out which profiles are unapproved.